To report a $500.00 spend limit to Claude Desktop, an LLM gateway sends `50000`, which is the amount multiplied by 100. The number goes in `monthly_limit`, inside the `extra_usage` object of the `GET /api/oauth/usage` response, and that same field is used for daily, weekly and monthly periods alike. The amount spent follows the same scale in `used_credits`, where `"used_credits": 27140` stands for $271.40 when `currency` is `USD`.